# A Python guard for requests that involve a `compaction` block

On-demand compaction in the Claude API (beta `compact-2026-09-04`) returns a signed `compaction` block that stands in for older messages, followed by the recent turns that the client keeps. Several of its rules can be enforced locally before a request leaves. Here `body` is the request dictionary and `betas` is the list of beta header values, and the block is assumed to be sent as its own `assistant` message.

```python
def guard(body, betas):
    assert not ("compaction" in body and "context_management" in body)
    msgs = body["messages"]
    blocks = [b for m in msgs if isinstance(m["content"], list)
              for b in m["content"] if b.get("type") == "compaction"]
    assert len(blocks) <= 1
    if blocks:
        assert "compact-2026-09-04" in betas
        if "tool_changes" in blocks[0]:
            assert "inline-tools-2026-09-15" in betas
```

The first assertion keeps the `compaction` field and `context_management` out of the same request. The second catches a history that accumulated summaries, which the API answers with a 400. A repeat compaction starts from the current block, and afterward only the newest block travels.

The last assertion concerns `tool_changes`, the field that appears when the compaction request also carried `inline-tools-2026-09-15`. Tool changes carry over only if the block goes back unmodified and that header accompanies it every time.

Two rules need state from your application. One is the boundary of the kept turns: a `role: "system"` message inserted between the block and those turns breaks their thinking, so re-declarations go after the new `user` turn, which follows them. The other is the history of summarizing models. Kept thinking verifies only if each compaction request since it was produced ran on a model with preserved thinking, so record the model for every compaction.